**Undoing "Never for this plugin" in Claude Code**

*A while back I told Claude Code never to suggest the TypeScript language server plugin. Now I'm on a TypeScript project and I want the offer again. Is "never" really permanent?*

It can be reversed. Choosing **Never for this plugin** in the **LSP plugin recommendation** dialog is recorded in the `lspRecommendationNeverPlugins` list in `~/.claude.json`, Claude Code's configuration file. Entries are ids in `name@marketplace` form. Remove your plugin's id from that list and Claude Code can offer it again. For the official TypeScript plugin the id is:

```
typescript-lsp@claude-plugins-official
```

You can also install the plugin yourself at the Claude Code prompt with `/plugin install typescript-lsp@claude-plugins-official`.